Tool calls made by a workflow run's threads in Claude Managed Agents (beta) are answered from the primary stream, which is the session's event stream. A workflow run is one execution of a program that an agent wrote to run many agents, each in its own thread. Those threads can be listed, read and streamed like any child thread. One caution applies to the tools themselves: a run can create more than one thread for the same piece of work, so make them safe to call twice.